A business school student preparing a presentation on AI adoption has chosen a music and podcast company as her example. Her first slide needs to show how big that company is, so the audience understands the scale of its engineering work.

Anthropic's customer case study on Spotify, which covers Spotify's use of the Claude Agent SDK for code migrations, supplies a profile she can cite. It describes Spotify as the world's most popular audio streaming subscription service. It puts the user count at more than 713 million across 180+ markets, and says the service offers access to over 100 million tracks, 7 million podcast titles and 350,000 audiobooks.

She labels the slide as the case study's description, since the ranking and the counts are Anthropic's account at the time the case study was written.